The SpotDraft plugin gives Claude several ways to find contract information once a SpotDraft workspace is connected. According to its Claude marketplace listing, Claude can pull up a contract's details, metadata and version history. It can also search and filter across the entire contract repository, and it can look up counterparties and templates.